The owner of a bicycle repair shop has an idea she can explain in two sentences: customers book a repair slot, and mechanics see the day's list. She has a Form.io project in mind as the backend, but her starting point is only that description.

In the Form.io plugin for Claude, the skill meant for this starting point is formio-application, the default "build me an app" orchestrator. It builds a new application backed by a Form.io project from a plain-language idea, which is what she has. The skill also handles a second case: extending an existing app with a new feature. If she later wants the booking app to gain a parts-request feature, that request falls within the scope of formio-application too.